Linked billing is a Claude Console feature for organizations that use Claude inside a third-party app. A member with the Admin or Billing role links the Claude Console organization to the app, and from then on the organization pays Anthropic directly for its Claude usage in that app. No API key is shared at any point. The feature is in beta, and not every app offers it yet, so whether it can be used depends on the particular app.